Callum, a freelance developer, has three test prompts for his new recipe-formatting skill and has run each one once with the skill and once without. He is now staring at the spread figures in his summary file, trying to decide whether they show that the skill is consistent.

They can't show that yet. In an Agent Skill's `benchmark.json`, the file that aggregates an iteration's eval results, the standard deviation (`stddev`) is only meaningful with multiple runs per eval. In early iterations with just 2-3 test cases and single runs, the numbers to read are the raw pass counts and the `delta`, the differences in pass rate, time and tokens between the `with_skill` and `without_skill` configurations.

Callum sets `stddev` aside for now. The statistical measures become useful as he expands the test set and runs each eval multiple times.